**The trigger string for redacted thinking**

A special trigger string, sent to Claude for testing purposes, forces the response to contain a redacted thinking block. That kind of block holds Claude's reasoning in encrypted form and normally appears with extended thinking in the Claude API when internal safety systems flag the thinking. Producing one on demand helps a developer confirm that the application handles redacted responses gracefully and doesn't crash.